An ID such as `fdis_01SDCCSbTxrXDpWc1phhtcfK` has the `fdis_` prefix that Claude API federation issuer IDs begin with. A federation issuer is an organization's record of a trusted external OIDC identity provider. To fetch that record with the beta Get Federation Issuer endpoint, place the ID at the end of the URL, giving `GET /v1/organizations/federation_issuers/fdis_01SDCCSbTxrXDpWc1phhtcfK`. That string is the endpoint's single path parameter, named `federation_issuer_id`.